**An authorized `tools/list` request in MCP 2026-07-28**

`tools/list` is the JSON-RPC method in this example of an authorized Model Context Protocol (MCP) request over HTTP, under protocol version 2026-07-28. The client posts to `/mcp`, and the `Authorization` header holds the bearer access token. The method name appears both in the body and in the `Mcp-Method` header, while `params._meta` carries the protocol version, client info and client capabilities.

```http
POST /mcp HTTP/1.1
Host: mcp.example.com
Authorization: Bearer <access-token>
Content-Type: application/json
Accept: application/json, text/event-stream
MCP-Protocol-Version: 2026-07-28
Mcp-Method: tools/list

{
  "jsonrpc": "2.0",
  "id": 1,
  "method": "tools/list",
  "params": {
    "_meta": {
      "io.modelcontextprotocol/protocolVersion": "2026-07-28",
      "io.modelcontextprotocol/clientInfo": {
        "name": "ExampleClient",
        "version": "1.0.0"
      },
      "io.modelcontextprotocol/clientCapabilities": {}
    }
  }
}
```